Strong evidence of problem-solution fit, the condition for leaving a startup's Idea stage, comes when a founder's hypothesis addresses one or more top complaints that existing products have left unresolved. If it addresses none, that is worth knowing too. Such complaints appear in reviews on G2, Capterra, Reddit, and the App Store, which serve as essentially free qualitative research on rivals' customers. Anthropic's "The Founder's Playbook: Building an AI-Native Startup" says Claude Code can synthesize those reviews, and its exercise gives the complaint-finding task to Claude Cowork.